A longtime customer asks for a price on another batch and gives only a part number, with no print, 3D file or written dimensions. The customer service clerk wonders what part description the workflow will produce from so little.

It produces none. The claude-for-manufacturing plugin's geometry estimate contract sets `geometry_path` to `none` when there is no geometry in the package, as with a repeat part named by number only. A geometry estimate describes the stock, datums, features, setups and operations of a part, and on this path no estimate is made.

The line can go one of two ways. It is priced from its routing or actuals after Gate 3, the point in the RFQ-to-quote chain after which the `quote-build` skill derives hours. Otherwise a question goes back to the customer.